**Writing error handling for key revocation on the Claude API. Which failures should I plan for?**

The Revoke API Key endpoint (`POST /v1/organizations/api_keys/{api_key_id}/revoke`, in the beta organization section) has two error codes of its own:

- `api_key_requester_unconfirmed`, with HTTP status 403
- `sandbox_egress_restricted`, with HTTP status 403

Both appear as the value of `error.details.error_code` in the response body. These two are not the complete list of possible failures, because this method, like any other in the Claude API, can also return the general HTTP errors. Give 5xx responses their own branch: after one of those the key might still work, so the revoke request should be sent again.